`stream.get_final_message()` in the Claude Python SDK returns the assembled, complete message after streaming finishes. It is called inside the `with client.messages.stream(...) as stream:` block, once the loop over `stream.text_stream` has ended. Users see text in real time, and the application also gets a full message object for database storage, further processing or other logic. `client`, `model` and `messages` are the SDK client, model name and conversation.

```python
with client.messages.stream(
    model=model,
    max_tokens=1000,
    messages=messages
) as stream:
    for text in stream.text_stream:
        # Send each chunk to your client
        pass

    # Get the complete message for database storage
    final_message = stream.get_final_message()
```